Jonas relies on autocomplete for nearly everything. Trying to reach `/heapdump` in Claude Code, the freelance developer typed the first few letters, expected the rest to be suggested, and saw this kind of message:

```
No commands match "/name"
```

He concluded the command didn't exist and gave up too early. `/heapdump` is a hidden command, one of a few that Claude Code keeps out of the `/` menu by design even though they are available. A partial name never brings a hidden command into the menu. If the partial matches nothing visible, Claude Code shows the same no-match message it uses whenever nothing matches.

Jonas needs to keep typing. Once the full name `/heapdump` is entered, Claude Code lists it, and submitting that full name runs the command.